"At what point should my app turn on sound?" asks a developer writing a remote music-lesson tool for Windows. She cannot tell whether audio belongs in the join request or somewhere later.

The Zoom plugin's session join pattern for the Zoom Video SDK on Windows (anthropics/knowledge-work-plugins) splits the job in two. Before joining, it tells the session context, the settings object passed to `joinSession`, not to connect audio and to start muted:

```cpp
context.audioOption.connect = false;  // Connect in onSessionJoin
context.audioOption.mute = true;
```

Audio is then started inside `onSessionJoin()`, the callback that runs once the session has been joined. There the app gets the audio helper from the SDK object `g_sdk` and calls `startAudio()`:

```cpp
void onSessionJoin() override {
    g_sdk->getAudioHelper()->startAudio();
}
```

The example's code comments mark connecting audio in this callback as important.